# Decision Guide: A Local Folder or a Project for Claude Cowork?

Claude Cowork needs a place to work, meaning one location from which it reads context and to which it saves finished work. You choose that location by selecting **Work in a folder** in the chat bar. There are two kinds.

| | Folder on your computer | Project |
|---|---|---|
| How you get one | Pick it in the Claude desktop app | Create it from **Projects** in the sidebar |
| What it offers | Cowork reads what is there and saves new files alongside it | It keeps its own files, instructions, and memory across sessions |

**Choose a folder when the material is on your computer.** You can sign in to Claude through the desktop app or through claude.ai, but work that involves files on your machine belongs in the desktop app. A set of PDFs saved on your laptop is an example.

**With a folder, decide how wide to make it.** A folder can be scoped to a single piece of work, such as the research for one brief. It can also be a broader directory that several tasks share. In both cases Cowork places the files it creates next to the ones already there.

**Choose a Project when the work continues across sessions.** A Project holds its own files, instructions, and memory from one session to the next, which suits work that you return to repeatedly.